`type_unknown` is the flag Claude is instructed to apply when an entity table shows a Delaware entity with no type, and neither the March 1 nor the June 1 deadline is computed until the user confirms. The caution guards against giving an LLC the corporation's March 1 annual report date. That mistake can produce false "overdue" flags hiding the real June 1 exposure, or a user may assume March 1 applies universally and miss the LLC's June 1 deadline. The rule belongs to the entity-compliance skill in Anthropic's corporate-legal plugin.